# Why does the Claude API starter code contain no key?

Newcomers to the Anthropic SDKs often search the starter programs for a credential and find an empty pair of parentheses. The client, which is the object that sends requests to the Claude API, is constructed with no arguments in each of these languages:

```python
client = anthropic.Anthropic()
```

```typescript
const client = new Anthropic();
```

```csharp
var client = new AnthropicClient();
```

```go
client := anthropic.NewClient()
```

The credential is arranged outside the program, in one of two ways. Signing in with `ant auth login`, the `ant` CLI's sign-in command, is recommended for local development, and the SDK then uses those credentials automatically unless `ANTHROPIC_API_KEY` is set. The other way is to export an API key as `ANTHROPIC_API_KEY`, which the SDK reads automatically.

With a client in hand, the program sends a Messages API request, and the method name follows the language. Python calls `client.messages.create(...)`. TypeScript awaits the same name with an object, `await client.messages.create({...})`. C# capitalizes it and passes a parameter type, `await client.Messages.Create(new MessageCreateParams {...})`. Go uses a different verb and takes a context first: `client.Messages.New(context.Background(), anthropic.MessageNewParams{...})`.

An `export ANTHROPIC_API_KEY="sk-ant-..."` command sets the variable for the current shell session, so start the program from that shell. The commands are `python quickstart.py` for Python, `npx tsx quickstart.ts` for TypeScript, `dotnet run` for a C# project whose code is in `Program.cs`, and `go run .` for a Go module whose code is in `main.go`. On Windows, a developer who signed in with the CLI inside WSL should also run the code inside WSL so that it finds the sign-in.